**What an LLM gateway misses**

Routing Claude Desktop on a third-party provider (3P) through an LLM gateway exposes model requests and responses to that gateway. Session events recorded on the device, permission decisions among them, never reach it, so the capture plan should be settled ahead of rollout. An admin who wants the shell commands Claude runs to appear in the OpenTelemetry export sent to the organization's collector adds `toolDetails` to the `otlpContentCapture` setting. Lengthy commands arrive in shortened form.